**Reviewer's checklist for a use-case-triage output**

Outputs of the ai-governance-legal plugin (GitHub repository anthropics/claude-for-legal) are drafts for attorney review. A reviewer reading a result from its `use-case-triage` skill can check it against the format the skill prescribes.

Every output should contain:

- A work-product header, set by the plugin config's `## Outputs` section and varying with the user's role.
- **USE CASE**, restating the proposal as Claude understood it.
- **CLASSIFICATION**, reading APPROVED, CONDITIONAL or NOT APPROVED.
- **Registry match**, showing whether the team's use case registry held a Direct match, a Near match (with that entry named) or No match.
- **Reasoning** of 1-3 sentences.
- **Red lines triggered**, either None or a list of those that apply.

A CONDITIONAL output adds a requirements table, where each requirement has an owner. The pairings in the skill's template are examples. An AI impact assessment is assigned to AI governance counsel, and a privacy review or PIA to privacy counsel. Product owns a human-in-the-loop requirement with no automated decisions, while disclosure to affected parties is shared by Product and Legal. Restricting the use case to a specific approved vendor falls to Procurement, and legal sign-off goes to the GC.

A NOT APPROVED output instead needs a **Reason** that cites a specific red line, policy prohibition or registry entry. The field describing a version that could work is optional, so its absence is not an omission. The skill instructs Claude to fill it only when a narrower version, such as one keeping a human in the loop for every adverse decision, is genuinely possible, and warns against offering a workaround for every rejection.